**Why the batch discount comes without zero data retention**

Claude's Message Batches API trades immediacy for price. A developer submits many Messages API requests together, the system works through them asynchronously, and usage costs 50 percent less than standard API prices. Most batches finish in under an hour, although processing might take up to 24 hours.

That delay has a consequence for data. Between submission and processing, the requests must exist somewhere. Between processing and download, the responses must exist somewhere too. The server is that place. Storing inputs and outputs until the batch completes and its results are retrieved is therefore a built-in property of asynchronous processing.

The same property explains the feature's standing on zero data retention (ZDR). Batch processing is listed as not eligible for ZDR, and the stated reason is that asynchronous storage is required, with data retained for up to 29 days. Batch processing is also not eligible for HIPAA. A workload that is bound by either requirement does not fit the `/v1/messages/batches` endpoint, however large its volume or however relaxed its deadline.

It helps to keep eligibility apart from the protections that batches do have. A batch and its results are isolated within the Workspace that created them, reachable only by API requests in that Workspace or by users permitted to view Workspace batches in the Console. Requests inside a batch are processed independently, with no data leakage between them. Downloading results in the Console can be disabled for a whole organization or for individual workspaces. These measures control who can reach stored batch data. They do not remove the storage, and they do not make batch processing eligible for ZDR or HIPAA.